**Q: I'm publishing a Claude Code plugin with a few slash commands. What stops them from clashing with commands in someone else's plugin?**

Namespacing the command names is the recommended protection. The marketplace-considerations reference in the command-development skill of the plugin-dev plugin (in the anthropics/claude-plugins-official repository) advises giving distributed commands names that avoid collisions with commands from other plugins. It lists three approaches: a plugin prefix (`/plugin-command`), a category (`/category-command`), or a verb-noun pair (`/verb-noun`). Its own template names the command `plugin-name-command` and picks the plugin-name prefix, explaining the choice inside an HTML comment:

```markdown
Chosen approach: plugin-name prefix
Reasoning: Clearest ownership, least likely to conflict
```